A graduate student studying contributor agreements wants to know how a company can tell, on receiving a file, that the sender did not write it. He picks Anthropic's plugin for advisors as his example.

The Claude for Financial Advisors Individual Contributor License Agreement v2.2 answers with a required label. Section 7 covers work that is not the contributor's original creation. When such work is submitted to Anthropic, PBC, it must be conspicuously marked with this wording:

"Submitted on behalf of a third-party: [named here]"

The bracketed part is where the third party is named. The marking is one of several conditions in Section 7: the work is also submitted separately from any Contribution (the contributor's own original work), with complete details of its source and of any license or other restriction the contributor personally knows about.